Mei-Lin builds a hobby game on weekends. She chats with Claude about level design and uses Claude Code with her Max account for the programming. She has made her choice about training for chats and is now looking for a way to make the same choice for her programming work.

The setting she already used covers both. For consumer plans such as Claude Free, Pro and Max, the model training setting applies to chats and to coding sessions, including Claude Code use from accounts on those plans. It is the "Help Improve Claude" toggle under Settings > Privacy.

With it off, new chats and coding sessions are not used for future model training, and stored ones are left out of future runs. Training already started and models already trained still include her data. Conversations flagged by safety classifiers may still serve trust and safety purposes.